Anthropic's Privacy Policy explains a person's rights over their personal data, including with respect to Anthropic's training activities for Claude. Among them are the right to request a copy of one's personal data, the right to object to its processing, and the right to request that it be deleted. Anthropic says it makes every effort to respond to such requests. It also cautions that the rights are limited and that acting on requests about its training dataset is a complex process.